A CEO has one large investment to make next year and is torn between waiting for better models, negotiating lower AI prices, or fixing how the company stores and shares what it knows.

The 2026 State of AI Agents Report draws a strategic takeaway from Anthropic's 2025 Economic Index that favors the third choice. It says the biggest barriers to enterprise AI value are not model capabilities or costs but organizational readiness, especially around data accessibility and context aggregation, that is, gathering the information an AI system needs for a task. The report argues that companies investing in making their internal knowledge accessible to AI systems will be better positioned to capture value from increasingly capable models.